**Q: I'm nervous about letting Claude kick off data collection in our Tres Finance org. Do I get a chance to see what it's about to do first?**

Yes. The tres-data-collection-commit skill, part of the TRES Finance plugin for Claude Code, tells Claude to show a short plain-text summary before triggering a commit, which is Tres Finance's name for an on-chain data collection run. The summary lists the org, the collection mode and the wallets, then asks for explicit confirmation:

```
About to trigger a Commit in Tres Finance:

  Org:       Acme Labs
  Mode:      Full data collection (transactions + balances)
  Wallets:   All wallets in the org

Shall I run it now?
```

Only an affirmative reply such as `yes`, `confirm` or `go ahead` counts. The skill has Claude treat any other reply as "not yet" and ask what you want to change.